Claude Opus 5.6, with the model ID `claude-opus-5-6`, is the recommended default on the Claude API for most work, and that includes complex agentic coding. Claude Fable 5.2, with the ID `claude-fable-5-2`, sits one step above it. Fable 5.2 is meant for the hardest long-running agentic and research tasks, and its pricing is 2x that of Claude Opus 5.6.